Lighter extraction work and long, multi-turn tasks went to different models at Eve Legal, the AI platform for plaintiff law firms profiled in an Anthropic case study. For the lighter extraction jobs, Eve used Claude Sonnet. The hardest scenarios, along with the long multi-turn tasks, were sent to Claude Opus. When the case study was written, the specific model serving as production default for Eve's most complex work was Claude Opus 4.8.